**To read a diff, the PR review example in claude-code-base-action must give Claude unrestricted Bash access, surely?**

It doesn't. The PR code review example in the Claude Code Base Action README allows only two specific git commands through Bash, plus four file tools, using the `--allowedTools` flag in the `claude_args` input:

```yaml
claude_args: '--allowedTools "Bash(git diff --name-only HEAD~1),Bash(git diff HEAD~1),Read,Glob,Grep,Write"'
```

The two Bash entries are `git diff --name-only HEAD~1` and `git diff HEAD~1`. The remaining tools are `Read`, `Glob`, `Grep` and `Write`. That list is narrower on the git side than the `Bash(git:*)` pattern in the README's other examples, since it spells out each permitted command in full.